**`call.result("...").status(...)` in the Claude Rust SDK**

`call.result("...")` followed by `.status(ToolResultBlockParamStatus::Running)` builds the first answer to a slow call under async tools on the Messages API, marking it unfinished. `error_result()` is the wrong helper for any result with `status`, since it sets `is_error` and a block can't carry both fields. `.add_tool(...)` declares the required wait tool, and `ClientBuilder` supplies 10 retries.

```rust
anthropic::ClientBuilder::from_env().max_retries(10).build()?

.add_tool(WaitTool20261101::new().max_wait_seconds(600))

call.result("...").status(ToolResultBlockParamStatus::Running)
```